**Q: My Claude Code custom command grabs one argument with `$ARGUMENTS.0`. That's still the correct syntax, right?**

No, that dot form is the older one. Claude Code 2.1.19, released January 23, 2026, changed the indexed argument syntax, which picks out one argument by its number, from `$ARGUMENTS.0` to bracket syntax:

```
Before 2.1.19: $ARGUMENTS.0
From 2.1.19:   $ARGUMENTS[0]
```

The same release also added a shorthand for accessing individual arguments in custom commands: `$0`, `$1`, and so on. Update your command to use either the bracket form `$ARGUMENTS[0]` or the short numbered form. If you are unsure whether your installation includes this change, `claude --version` prints the version you are running.